# Where telemetry settings live for Claude Code cloud sessions

Claude Code can export metrics and events through OpenTelemetry (OTel). On a developer's laptop, the export is switched on with variables in a shell profile or a managed settings file. Cloud sessions behave differently because they do not run on the laptop. They run in cloud environments, and Claude Tag channel sessions belong to the same group. A managed settings file or shell profile on a user's device therefore does not configure the telemetry that these sessions send.

For sessions in Anthropic-hosted environments, an administrator sets `CLAUDE_CODE_ENABLE_TELEMETRY` and the `OTEL_*` variables in one of two places.

The first place is the `env` block of the organization's server-managed settings. Claude Code fetches these settings at startup wherever they apply. A block for this route looks like this:

```json
{
  "env": {
    "CLAUDE_CODE_ENABLE_TELEMETRY": "1",
    "OTEL_METRICS_EXPORTER": "otlp",
    "OTEL_LOGS_EXPORTER": "otlp",
    "OTEL_EXPORTER_OTLP_PROTOCOL": "http/json",
    "OTEL_EXPORTER_OTLP_ENDPOINT": "https://collector.example.com:443"
  }
}
```

The second place is the set of environment variables on a cloud environment itself, using the same keys.

Server-managed settings have two gaps in coverage. They do not configure Claude Tag sessions, which are reached through the environment's variables instead. They also do not configure Cowork: Cowork sessions don't receive server-managed settings, so the `env` block above leaves their telemetry unconfigured, and Cowork is set up separately. An organization that uses cloud sessions, Claude Tag and Cowork cannot cover all three with a single server-managed block.